**Facilitators and the charter of a new MCP interest group**

Facilitators are the leaders of an interest group, the type of Model Context Protocol (MCP) group that identifies and discusses a problem. Once a proposed interest group is sponsored, its Facilitators organize the group and submit a charter. The submission works the same way as it does for a working group, with the charter file placed under `docs/community/interest-groups/`.